**Q: Can't I zip my plugin straight into the Cowork outputs folder and skip a step?**

Anthropic's create-cowork-plugin skill says not to. It instructs Claude to always create the zip in `/tmp/` first and then copy it to the outputs folder, because writing directly to the outputs folder may fail due to permissions. A `.plugin` file is a zip of the plugin directory, and the skill builds it with this command:

```bash
cd /path/to/plugin-dir && zip -r /tmp/plugin-name.plugin . -x "*.DS_Store" && cp /tmp/plugin-name.plugin /path/to/outputs/plugin-name.plugin
```

The `-x "*.DS_Store"` part leaves `.DS_Store` files out of the archive.